A fitness app's infrastructure lead sketches three new access rules for Claude: shell into a build server over SSH, open a metrics dashboard served by HTTPS on port 9443, and call a service at a private network address.

Allow entries can't deliver any of the three when Claude runs in an environment that Anthropic hosts. An allow entry is a domain entry with `{"type": "allow"}` as its `action`, managed through the Claude Tag API, which is in beta and open to Claude Enterprise organizations only. In an Anthropic-hosted environment it can't give Claude access to:

- a non-HTTP protocol, such as SSH
- HTTPS on a port other than 443
- a private network address

The `ports` field takes numbers from 1 to 65,535, but listing 22 or 9443 there doesn't lift these limits.